"Remember, this client is a family bakery and hates corporate language." Hannah, a freelance consultant, types some version of that reminder before every proposal, and then digs out last spring's report to paste in.

She can replace the ritual with a client account hub, built as a project in the Claude app. A project keeps a knowledge base of uploaded documents and a set of project instructions, and both apply to every chat within it. Hannah uploads the bakery's brand guidelines, her past deliverables and the communication history, so they live in one place. She then clicks "Add" or "+" next to "Instructions", tells Claude to match the client's tone and reference the client's specific context when creating proposals or reports, and clicks "Save instructions". Later chats in that project follow those directions and draw on those files.